A sticky note on Amara's monitor lists the extra folders she has brought into today's Claude Code session: a shared design-tokens folder and a sibling API project. The note is out of date by lunchtime.

She can retire it with a Claude Code status line, the customizable bar that runs her script and prints its output at the bottom of the screen. Claude Code sends the script JSON on stdin, and `workspace.added_dirs` in that JSON lists the additional directories added with the `/add-dir` command or the `--add-dir` flag. When nothing has been added, the field is an empty array, so a script can check its length.

```python
import json, os, sys
dirs = json.load(sys.stdin)["workspace"]["added_dirs"]
if dirs:
    print("extra: " + ", ".join(os.path.basename(d) for d in dirs))
else:
    print("no extra directories")
```